# Showing Claude what a web page looks like

A real-estate app wants Claude to review how listings appear on partner sites. Its developer saves page captures as PNG files and isn't sure how to get them in front of Claude during a browsing session.

Implement `screenshot` in a driver for the beta browser toolset, available in the Anthropic Python and TypeScript SDKs. The driver is your `BetaAbstractBrowserToolset20260801` subclass. The method receives a `BetaBrowserScreenshotInput`, which carries `tab_id`, and returns a `BetaScreenshotResult` containing the image as base64 data plus its media type.

```python
def screenshot(
    self, context: BetaToolsetCallContext, input: BetaBrowserScreenshotInput
) -> BetaScreenshotResult:
    data = self.backend.png_base64(input.tab_id)
    return BetaScreenshotResult(data=data, media_type="image/png")
```

TypeScript returns an object and spells the second field in camelCase:

```typescript
return { data: await this.backend.pngBase64(input.tab_id), mediaType: "image/png" };
```

In both snippets `backend` is the app's own browser wrapper, and its capture method returns a base64-encoded PNG for the given tab.